Several months of experimentation turned some of an in-house legal group's biggest pain points into repeatable processes. One covers the review of marketing material, another handles contract redlining, a third assesses employees' outside business activities for conflicts of interest, and the last drafts privacy impact assessments. These are the four Claude workflows of Anthropic's legal team, as the company presented them in an article dated December 8, 2025.